**I already have an app talking to Apple's on-device model. If I add Claude through Anthropic's Swift package, I assume I need to learn a separate Claude-specific API for those calls?**

No, the API is the one you already use. With the beta Swift package announced in the claude.com changelog on June 9, 2026, you call Claude from Apple's Foundation Models framework through `LanguageModelSession`, the same API that you use for Apple's on-device model. Anthropic describes the package as putting Claude "behind the same API as Apple's on-device model." One API, `LanguageModelSession`, therefore covers both the local Apple model and Claude.